Everyone at a small surveying firm works on Windows PCs, so the developer of its site-report assistant types file locations the way the desktop displays them. A colleague asks whether `scripts\helper.py` is acceptable, given that nobody in the office uses anything else.

It isn't recommended. Agent Skills, which bundle `SKILL.md` instructions with reference files and scripts for Claude, should always use forward slashes in file paths, even when written on Windows. Unix-style paths work across all platforms, while Windows-style backslash paths cause errors on Unix systems. The author's own operating system makes no exception to the rule.

| Avoid | Use |
|---|---|
| `scripts\helper.py` | `scripts/helper.py` |
| `reference\guide.md` | `reference/guide.md` |

The developer searches every file in the Skill for backslashes in paths and replaces each one with a forward slash.